A freelancer is building a writing assistant for interior designers. It should remember each designer's preferences and current projects, and it should understand what its saved notes are for without being told in every conversation.

The starting point is a memory store, the beta Claude Managed Agents resource that keeps text documents across sessions. Creating one takes a `name` and a `description`. In the Python SDK:

```python
store = client.beta.memory_stores.create(
    name="User Preferences",
    description="Per-user preferences and project context.",
)
print(store.id)  # memstore_01Hx...
```

The `description` is more than a label for humans: it is passed to the agent to explain what the store contains, so the freelancer words it with the agent as reader. The response includes an `id` of the form `memstore_...`. He saves that value, because it is what he passes when attaching the store to a session.